**Matchers and the `TaskCreated` and `TaskCompleted` hooks**

`TaskCreated` and `TaskCompleted`, the two task-related hook events in Claude Code, have no matcher support. A matcher is the filter that some other events accept, as `SubagentStart` does for agent type names. Because these two events take none, a handler registered on either one runs on every occurrence of that event, and its configuration entry lists only the handlers:

```json
{
  "hooks": {
    "TaskCreated": [
      {
        "hooks": [
          {
            "type": "command",
            "command": "/path/to/check-task.sh"
          }
        ]
      }
    ]
  }
}
```